"Do we have to prove ownership twice?" asks the developer of a phishing triage bot. The bot calls Claude through Amazon Bedrock, and a newer log summarizer in the same AWS account uses Claude Platform on AWS.

One link is enough. Linking an AWS account to an Anthropic organization, which proves that the organization administers it, covers both platforms in that account: Amazon Bedrock and Claude Platform on AWS. She enters the account's ID in the Verification Portal, an account admin runs a short setup in AWS, and the portal checks the result.

If Claude Platform on AWS is set up after linking, she opens the account under **Linked accounts** and clicks **Refresh**, first checking for reasons to wait, because she can't undo that link herself. To get Enterprise Frontier Safeguards or zero data retention on Amazon Bedrock, the link starts from AWS instead.